**Running Claude Code without project rules**

A session can be started so that Claude Code skips the project's rule files in `.claude/rules/`. Check your version before relying on this: in releases earlier than v2.1.211, on-demand rules, including those scoped to paths and those in nested `.claude/rules/` directories, were loaded despite the exclusion. The way to skip project rules is to leave `project` out of `--setting-sources`.